Low signup rates, or the need for a growth plan, are the cases that call for the audit skill in the Claude plugin Email List Growth - Automations.app. Named email-list-growth-audit, it examines a signup funnel or website URL. From there it sets priorities for list growth among offline channels, social, landing pages, forms and popups.